Work is split between two parties when an end customer's approved Anthropic program needs to apply through a platform built on Claude. The platform's part is to create a link for that customer's user profile, deliver it, and, on some cloud platforms, link its cloud accounts as well. The customer's part is to tie the user profile to their own Anthropic organization. That happens on the site where organizations apply to programs, the Verification Portal, and the link that leads there is called an enrollment link.